Someone who wants to look up Celayix workforce management records from inside an LLM (large language model) has a plugin for that in the Claude marketplace. Employees, shifts, customers, sites, services, time off and qualifications can all be queried this way. The plugin is called Celayix, and its maker is Celayix.